**Briefing for a reviewer of dsar-response drafts on an access request**

**What the skill leaves to people.** The dsar-response skill in Anthropic's claude-for-legal privacy-legal plugin drafts replies to Data Subject Access Requests (DSARs) but never sends them; a human reviews and sends. It has no role in querying systems directly, which falls to a human or a connected tool while the skill walks through the checklist. Close exemption cases come to a lawyer as flags, not as decisions.

**The acknowledgment draft.** Expect the request type (access, deletion, portability or correction), the date of receipt, a one-sentence restatement of what was asked, and a target date for the substantive response. That date is no later than the regime's statutory deadline, and it follows the internal SLA, the team's own response target, if that is tighter.

**The research behind the date.** Claude is told to research the response deadline currently operative for the right invoked and the jurisdictions that apply, along with any extension mechanism, the time it adds and the notice owed to the data subject. The clock-start default is receipt, verified per regime. Citations to the controlling statute or regulation carry pinpoint references, and effective dates are noted because these timelines are amended frequently and new state laws bring their own clocks.

**The access response draft.** A table sets out each category of personal data held, with its source, purpose and retention date. The data is attached with a secure delivery note, for instance a password-protected archive or a secure link with expiry. Third-party processors are named, and the requester learns of other rights such as deletion, correction or portability.

**Omissions.** Under "Data we did not include", each withheld category appears with its exemption and reason, and the letter notes where other individuals' data was redacted from support correspondence.